# Design note: retiring old names in an Anthropic PHP SDK codebase

Between 2026-08-31 and 2026-09-28, the Anthropic PHP SDK retired old names in two ways, and the two need different handling.

## Deprecated names

Version 0.50.0 (2026-09-18) deprecated `group_type` on rate limits in favor of `group`, which has a `display_name`. Version 0.52.0 (2026-09-28) deprecated `location` in the Vertex client and started accepting `region`. Code touching workspace rate limits can also adopt `include_inherited` and `source`, both added in 0.52.0. New code should use `group` and `region`.

## Replaced names

Version 0.45.0 (2026-08-31) renamed or removed these outright in the beta services, so they must change during the upgrade.

| Before 0.45.0 | From 0.45.0 |
|---|---|
| `Anthropic\Beta\Messages\BetaSkill` | `BetaContainerSkill` |
| `SkillNewResponse`, `SkillGetResponse`, `SkillListResponse` | `Anthropic\Beta\Skills\BetaSkill` |
| `displayTitle` | `displayName` |
| `latestVersion` | `latestVersionID` |
| `Version*Response` | `Anthropic\Beta\Skills\Versions\SkillVersion` / `DeletedSkillVersion` |
| `Anthropic\Page` from `$client->beta->files->list()` | `Anthropic\PageCursor` |
| `beforeID` / `afterID` | `page` / `ids` |

The short name `BetaSkill` needs care because it changed meaning. It once named the container skill reference (`skillID`, `type`, `version`). It now names the Skill object from `create()`, `retrieve()` and `list()`, so check the namespace of each use.

The `displayName` rename also applies to the `create()` parameter. Skill versions lost their Unix-timestamp `version` property and are addressed by a `skver_…` `id`. In file listings, `data` remains, `nextPage` takes over from `hasMore`, `firstID` and `lastID`, and `pagingEachItem()` is unchanged.